**Q: Most of our tasks are fine at the agent's usual effort, but one hard task deserves a different level. Can I set that for a single run in Claude Managed Agents?**

Yes. Create the session with the `agent_with_overrides` form of the `agent` parameter, which changes configuration for that session only, and put `effort` inside the override's `model` object. In Python, with `effort_level` holding the level you picked:

```python
session = client.beta.sessions.create(
    agent={
        "type": "agent_with_overrides",
        "id": agent.id,
        "model": {"id": "claude-opus-5-6", "effort": effort_level},
    },
    environment_id=environment_id,
)
```

The level has to be one that the named model supports, or the request fails with a 400 error. Because the `model` object is replaced in full, also repeat `inference_geo` there if the agent has a geo pin that this session should keep.